Full length is the measure at both points where the Claude API charges for Claude's reasoning. At generation, all thinking tokens are priced as output. On later turns, a thinking block still in the context is priced as input by the size of the complete thinking, however brief its summary reads. The one piece with no charge attached is the writing of the thinking summary itself.